**I've got notes about my job in `~/CLAUDE.md`. The `regulatory-legal` interview will pull from those to fill in answers, won't it?**

It is told not to. The `cold-start-interview` skill of the `regulatory-legal` plugin in anthropics/claude-for-legal instructs Claude not to read your home-directory `~/CLAUDE.md`, `~/user.md` or any other personal memory to pre-populate the interview.

The skill allows only two kinds of input: the answers you type and the documents you point at or paste in. If your notes contain something the setup should know, such as the regulators you follow, type it in your answer or paste it into the conversation.